**Why a sandboxed write to `.claude/skills` was refused**

When Claude Code ran in sandbox mode after February 10, 2026, it could no longer write into the `.claude/skills` directory, because such writes had been deliberately blocked. That day's changes also targeted command smuggling by handling heredoc delimiters with improved parsing. Both measures were part of Claude Code version 2.1.38.